**Q: Where does the tunnel token sit in a Compose MCP tunnel setup? I always thought it was inside `docker-compose.yaml`, so I planned to delete that file.**

It isn't there. In a Docker Compose deployment of an MCP tunnel on Claude Platform (research preview), neither `docker-compose.yaml` nor the `config/` directory holds secrets. Keep them if you expect to re-provision, or remove them as well.

The token's location follows your setup flow. The programmatic flow stores it in `data/tunnel-token`, while the manual flow keeps it in your shell environment. Private keys and certificates are in `data/`.

At teardown, remove the stored files with:

```bash
sudo rm -rf data
```

That command deletes files, so a token held in your shell environment under the manual flow is not part of it.